**One browser for a batch of tasks?**

*I've got twenty small jobs to run back to back. Can they share a driver, and whose job is cleanup afterward?*

They can share one, and cleanup is yours. The tool runner, which runs the agentic loop in Anthropic's Python and TypeScript SDKs, never closes a browser or computer toolset (both are in beta). A single driver instance, the object operating the browser or desktop, can therefore serve several runs. Close it yourself when the last job is done. In Python, opening the driver in a `with` block and running the jobs inside it handles this. In TypeScript, call `await browser.close()` in a `finally` block, where `browser` is your driver instance.